An allow rule such as `Bash(curl *)` can approve a command that the model asked to run outside the sandbox in a Python Agent SDK session. In that case the approval comes from the rule, and your own callback is left out. This is one example of how requests carrying `dangerouslyDisableSandbox: True`, the flag for unsandboxed execution with full system access, can bypass application code. The callback Claude Code skips is `can_use_tool`.